**My cron job fires once a week and I'd really rather not wait until Monday to learn it's broken. Is there a way to try it now?**

Yes, trigger a manual run. A scheduled deployment in Claude Managed Agents (beta) has a `run` endpoint that executes it outside its cron schedule, which lets you test the setup before committing to the schedule. With the Python SDK:

```python
run = client.beta.deployments.run(deployment.id)
```

The call creates a session immediately and writes a deployment run, the record of that attempt, with `trigger_context.type: "manual"`. Runs started by the cron schedule have the type `"schedule"` instead, so you can tell your tests apart in the run history. Manual runs work on a paused deployment as well.